**One long first block, interrupted**

Picture a Claude API request whose first block is still being written when output reaches `max_tokens` or the server timeout hits. Under Resumable Messages, a beta feature that lets a request pause, nothing has finished yet, so the list of finished blocks has no items. Had two blocks completed before a third was cut, the list would carry those two and omit the third. This list is the response's `content` field.